**Share button in a Claude Security Project**

Share is the control inside a Claude Security Project that gives specific teammates access to it. Claude Security is the vulnerability scanning capability built into Claude.ai, available in beta to Claude Enterprise accounts, and a Project is its unit of access control and billing. After clicking Share, you give each member one of three roles: Full, Triage, or View. Each person who uses Claude Security needs a seat that includes Claude Code.